# How to Take a Claude API Service Account from Creation to Archive

These steps use the Service Accounts endpoints in the beta organization part of the Claude API reference. In the paths, `{service_account_id}` is a placeholder for the identifier of one service account.

**1. Obtain a token.** You need an OAuth access token with the `org:admin` scope. Run `ant auth login --scope org:admin`, or get the token from a workload identity federation (WIF) rule. An Admin API key will not work for any step below.

**2. Create the account.** Send a POST request to the collection path:

```
POST /v1/organizations/service_accounts
```

**3. List the accounts.** Keep the path and switch the method to GET:

```
GET /v1/organizations/service_accounts
```

**4. Retrieve one account.** Append the identifier to the path:

```
GET /v1/organizations/service_accounts/{service_account_id}
```

**5. Update it.** The update operation uses the path from step 4, with POST as the method:

```
POST /v1/organizations/service_accounts/{service_account_id}
```

**6. Archive it.** Archiving has its own path segment, `archive`, placed after the identifier, and it is also a POST request:

```
POST /v1/organizations/service_accounts/{service_account_id}/archive
```

Steps 2, 5 and 6 all use POST, so the path is what separates them. With no identifier, the request creates a service account. With an identifier at the end, it updates that account. With `/archive` after the identifier, it archives the account. The `org:admin` OAuth access token from step 1 is required for each of these calls, including the two GET requests.